A parser that collects execution output from only one block type can miss some of it in Claude API responses. The code execution tool, which runs Claude's code in a sandboxed container, has two block types for output. One condition decides whether the second can occur: some other tool in the request names code execution in its `allowed_callers`. Under that condition, output may arrive as `code_execution_tool_result`; the other output type is `bash_code_execution_tool_result`.